Jonas has a supervisor script that restarts a long-running Claude Code agent with `CLAUDE_CODE_RESUME_INTERRUPTED_TURN=1`, which continues a turn that was cut short. After a weekend outage, the agent came back and carried out Friday's instructions, which no longer made sense.

He needs `CLAUDE_CODE_RESUME_INTERRUPTED_TURN_MAX_AGE_MS`, available in Claude Code v2.1.211 or later. It is the maximum age, in milliseconds, that the last transcript message may have for the turn to continue on resume, and it keeps Claude from acting on a stale prompt.

```bash
export CLAUDE_CODE_RESUME_INTERRUPTED_TURN=1
export CLAUDE_CODE_RESUME_INTERRUPTED_TURN_MAX_AGE_MS=1800000
```

This allows 30 minutes. Left unset or at `0`, most turns have no age limit, although a turn that ended in an API error is limited to six hours. A negative or non-numeric value results in a one-hour limit.